**Q: Only 100 skills came back. Where's the rest?**

100 results per page is the default on `GET /v1/organizations/analytics/skills`, the Claude API's beta Get Skill Usage endpoint. Set `limit` anywhere from 1 to 1000 to change the page size. To continue past a page, copy the `next_page` field from the response and send it as the `page` parameter. That value is an opaque cursor, not a page number, so pass it along unchanged.

```
GET /v1/organizations/analytics/skills?date=2026-03-02&limit=1000&page={next_page}
```

The endpoint is available on a Claude Enterprise plan to API keys with the `read:analytics` scope.